**Can I still call Claude Sonnet 4.5, Opus 4.1, Opus 4 or Sonnet 4?**

*An old tutorial uses `claude-sonnet-4-5-20250929`. I figured anything version 4 is fine on the Claude API.*

That model no longer works there. Four Claude 4-generation models are Retired on Anthropic-operated platforms, so requests to them fail:

| Model | Deprecated | Retired |
| --- | --- | --- |
| `claude-sonnet-4-5-20250929` | September 30, 2026 | November 30, 2026 |
| `claude-opus-4-1-20250805` | June 5, 2026 | August 5, 2026 |
| `claude-opus-4-20250514` | April 14, 2026 | June 15, 2026 |
| `claude-sonnet-4-20250514` | April 14, 2026 | June 15, 2026 |

On the Claude API, the Messages API answers these with a 404 `not_found_error`. For the tutorial, swap in `claude-sonnet-5-6`, the recommended replacement for Claude Sonnet 4.5. Partner-operated platforms such as Amazon Bedrock follow their own schedules.